**Speaking to Claude in a language other than English**

Besides English, people can talk with Claude in beta in Urdu, Ukrainian, Turkish, Thai, Telugu, Tamil, Tagalog, Swedish, Swahili, Spanish, Slovenian, Slovak, Serbian, Russian, Romanian, Portuguese, Polish, Persian, Norwegian, Marathi, Malay, Macedonian, Latvian, Korean, Kannada, Japanese, Italian, Indonesian, Hungarian, Hindi, Hebrew, Greek, German, French, Finnish, Estonian, Egyptian Arabic, Dutch, Danish, Czech, Croatian, Chinese (Mandarin), Catalan, Cantonese, Bulgarian, Bosnian, Belarusian, Arabic, and Amharic. Every plan gets these on the web, Claude Desktop, and Claude Mobile through voice mode.